Moving code off a Claude API key starts with the environment. While `ANTHROPIC_API_KEY` is set, the Claude SDK and the `ant` CLI use it and don't look for a CLI sign-in or Workload Identity Federation, so the variable must be unset everywhere the code runs. To see which credential the CLI has picked up afterward, run its status command:

```bash
ant auth status
```